`.github/workflows/workflow-hardening.yml` is a check in the anthropics/claude-agent-sdk-typescript repository. It looks at jobs that run the Claude Code action or mention `ANTHROPIC_FEDERATION_RULE_ID`, and it fails when such a job breaks the egress-firewall runner protection (`runs-on: ubuntu-24.04-firewall`) or the auto permission mode protection (`--permission-mode auto`). The check has a blind spot: it cannot see a job that calls Claude another way. The repository's CLAUDE.md therefore says to check new workflows by hand too.